**Picking up new skills without restarting Claude Code**

Newly installed skills could be loaded into a running Claude Code session in two ways introduced on May 27, 2026, in version 2.1.152. When a `SessionStart` hook installed skills itself, it returned `reloadSkills: true` so that they were usable in that very session. For a manual re-scan of the skill directories with no restart, the command was `/reload-skills`.